**How does my swap know where the summarized part ends?**

*Fairly new to this. My Python chat list keeps growing while Claude writes the summary in another thread. Once it's done, how do I tell which messages it covered?*

You note that at launch time. When starting a background compaction request on the Claude API (beta `compact-2026-09-04`), do two things: store the current length, and give the request a snapshot instead of the live list.

```python
sent = len(history)
# in the compaction call:
#   messages=history.copy()
```

New turns get appended while the request is in flight, so the list's later length says nothing about what was summarized. The stored `sent` does: the swap removes that many messages from the front and puts the returned summary message there.